`CompositePropagator` from `@opentelemetry/core` combines several OpenTelemetry propagators, listed in its `propagators` array, into one that can be registered globally. For the Anthropic TypeScript SDK, it holds a `W3CTraceContextPropagator` and a `W3CBaggagePropagator`, both from the same package. Passing the composite to `propagation.setGlobalPropagator`, with `propagation` imported from `@opentelemetry/api`, makes the SDK send both the `traceparent` and `baggage` headers.

```typescript
import { propagation } from "@opentelemetry/api";
import {
  CompositePropagator,
  W3CBaggagePropagator,
  W3CTraceContextPropagator,
} from "@opentelemetry/core";

propagation.setGlobalPropagator(
  new CompositePropagator({
    propagators: [new W3CTraceContextPropagator(), new W3CBaggagePropagator()],
  }),
);
```